Handling an exhausted fetch allowance in a Claude Messages API integration means checking two places, depending on how Claude reached the web fetch tool. If Claude was fetching from code it ran in code execution, the sign is a run that ends with an error. If Claude invoked the tool directly, the sign is a `web_fetch_tool_result` that holds an error. The allowance comes from the tool's `max_uses` parameter, and the code on that direct-call error is `max_uses_exceeded`.